**Our controller reviews a report that the system generates. I assume the sox-testing skill would call that IT-dependent manual rather than automated. Correct?**

Yes, that matches the skill's definitions. The sox-testing skill in Anthropic's Finance & Accounting plugin (anthropics/knowledge-work-plugins repository) sorts SOX controls into three types. Automated controls are enforced by the system, with no manual intervention. Manual controls are performed by personnel who apply judgment. IT-dependent manual controls are manual controls that rely on system-generated data. A person performs your controller's review, so it is not automated, and because it rests on data that the system produced, it fits the IT-dependent manual type.